**Turning on channels for an organization**

If people in your organization want chat messages or webhooks pushed into their Claude Code sessions, the organization may first need to enable channels, a research preview feature that is blocked by default on claude.ai Team and Enterprise plans. Two routes accomplish this. Someone with the Owner role can go to claude.ai and open Organization settings > Claude Code > Channels. The other route goes through managed settings, where the key `channelsEnabled` is given the value `true`.